**Saved model picks and effort levels on the move to 5.6**

A Claude Code user who had saved Opus 5.5 or Sonnet 5.5 to their account was moved to the 5.6 version by release 2.1.354 on December 21, 2026. Enterprise users moved only after an admin allowed it, and a model ID in settings was left alone. On Opus 5.6 and Sonnet 5.6, effort began at medium. Neither an effort level nor an auto-compact window saved for 5.5 came along, so users set them again through `/effort` or `/autocompact`. Going back to the earlier Opus takes `/model claude-opus-5-5`.